**`chromiumFlags` in Claude Desktop**

`chromiumFlags` is a setting in `claude_desktop_config.json` that Claude Desktop gained in v2.110.0, released on 2026-09-15. It was added for GPU-related switches such as `--disable-gpu`, which the app applies before graphics start up. The setting gave users a way to work around GPU driver crashes and rendering issues on launch. It also covered Microsoft Store installs of Claude Desktop, where command-line flags cannot be passed.